Grabbing the first piece of text from a response can hand an application incomplete JSON when it uses structured outputs with Claude Opus 5.6. The response can contain several `text` blocks, with unfinished JSON in an earlier one, so the final block is the one to take. Python and TypeScript developers also need error handling around their parsing call, because a JSON error can be raised by `client.messages.parse()`.